**hipaa-default: position among Claude Code hooks**

`hipaa-default` is a Claude Code mod for organizations under HIPAA. A mod is a plugin whose behaviour lives in a hooks module that hooks the engine's events. This one sits first in the `prepend` tier, ahead of the `sec-default` mod and ahead of whatever `prependPlugins` lists. From that seat, no other hook answers over it or goes on past it. Its rules refuse certain calls from mods and settings hooks that an administrator blocked or denied, unless the code is the organization's own.